A claude.ai project that had neither usage nor cost during the period gets no row, since a row requires a project-and-value combination with usage or cost. An untagged project that did spend, such as Office move at $150, is listed with its tag shown as `null`. Work done outside any project, such as a $500 line, shows `null` for the project and for the tag. This is how a Claude Enterprise organization's Usage and Cost Analytics API report behaves when grouped by both project and project tag, a beta option.